**Skill (Claude Code)**

A skill in Claude Code is a procedure or a piece of team knowledge, stored in a file at this path:

```text
.claude/skills/<name>/SKILL.md
```

Skills carry knowledge that a model cannot have, however much engineering it knows: how a particular team does a release, what its incident runbook says, or how it wants API docs written. The content rule for `CLAUDE.md`, the file Claude Code loads into every session, applies to skills as well. Write down only what Claude can't find on its own.